**Keeping settings consistent across command invocations**

To have a Claude Code plugin command use the same settings every time it runs, keep them in a file inside the plugin and load that file from the command. The `@` prefix references the file, `${CLAUDE_PLUGIN_ROOT}` supplies the plugin's location, and bash lines can bring in current details alongside the fixed settings:

```markdown
Load configuration: @${CLAUDE_PLUGIN_ROOT}/deploy-config.json
2. Current git branch: !`git branch --show-current`
```

These two lines come from a deployment example in the command-development skill of Anthropic's plugin-dev plugin, which names the approach Pattern 1, "Configuration-Based Commands".